**Finishing a migration to Claude Code Action v1.0**

Testing the migrated workflow in a non-production environment is the last thing that the Claude Code Action v0.x-to-v1.0 checklist asks for. Just before it comes the one item marked optional, for workflows that run in automation mode (those with a `prompt` input) and still need tracking comments, which that mode omits by default. The setting is limited to supported pull request and issue events, and other events produce an error. It is added under `with:` as `track_progress: true`.